**Q: What tools does the main Zoom MCP server have?**

Four, according to the tool reference in the Zoom plugin for Claude (`partner-built/zoom-plugin` in the anthropics/knowledge-work-plugins repository):

- `search_meetings` is a read-only tool for semantic meeting discovery.
- `get_meeting_assets` retrieves a specific meeting's summary, recording, whiteboards, Zoom Docs and related artifacts.
- `recordings_list` lists a user's cloud recordings.
- `get_recording_resource` retrieves recording-oriented assets for one meeting, including transcript-like, summary-like and playback resources.

Tools for creating and reading Zoom Docs are not in this set; they live on a separate server, `zoom-docs-mcp`. To confirm that the main server's list is still current, check the live response to the MCP protocol call `tools/list`.